"Where do the model name and the prompt go?" asks a developer building a planetarium app, who needs short explainers for several hundred astronomy terms generated in bulk and has only the outer list of entries sketched out.

In the Message Batches API, which runs Messages API requests asynchronously, those settings go in each entry's `params` field. The Anthropic Python SDK builds that value with `MessageCreateParamsNonStreaming`, imported from `anthropic.types.message_create_params`:

```python
from anthropic.types.message_create_params import MessageCreateParamsNonStreaming

params = MessageCreateParamsNonStreaming(
    model="claude-opus-5-6",
    max_tokens=16000,
    messages=[{"role": "user", "content": "Explain what a pulsar is"}]
)
```

Every entry in the batch has its own `params`, holding its `model`, `max_tokens` and `messages`. The non-streaming type matches a rule of the API: a batch request can't set `stream`. Note that this import path differs from the one for the `Request` wrapper, which lives in `anthropic.types.messages.batch_create_params`.